**Effort, `display`, thinking off: I keep mixing these up. Is there a simple way to pick among Claude's thinking controls?**

Start from what you want to change. If the goal is faster or cheaper responses, lower effort, because Claude can still think about the rare hard request at a low setting. If you only want users not to see the thinking text, set `display` to `"omitted"` and leave thinking on. Turning thinking off through `thinking.type` is the narrow option. It fits a short task that you've measured as still too slow at `low` effort, or code built and tested with no thinking that hasn't been retested yet. That option exists only on the Messages API, and some models, Claude Sonnet 5.6 among them, always think.